**Trading a while loop for events**

In a hand-built agent, the application owns the while loop and controls everything. An application can give up that job so that it only sends messages in and reads messages out, leaving the loop, the sandbox and resumability to Anthropic. On Claude Platform this pattern is a managed agent, and those messages are called events. Getting there takes three setup steps, creating first the agent, then its environment, then a session, after which the app sends events in and streams events out.